A team running a Claude Platform workspace may want zero data retention (ZDR) without giving up a customer-managed encryption key (CMEK). Legacy ZDR can't share a workspace with such a key, so it doesn't fit. The setup that does fit is also ZDR: the workspace's Sealed Safety Data is encrypted by Anthropic under the team's key before being written to the team's own bucket. This beta feature is Enterprise Frontier Safeguards (EFS).